Checking routing in a production Zoom Team Chat deployment involves three paths:

```
/team-chat/user-demo
/team-chat/bot-demo
/team-chat/api/*
```

The first two should be confirmed as the current UI routes. The third is a path pattern, and the check is that the reverse proxy forwards it correctly. These confirmations are listed in the "Quick Prod Checklist" of the deployment troubleshooting guide in the team-chat skill of the partner-built Zoom plugin for Claude.